The Claude Code setting `permissions.blockReadsOutsideWorkingDirectories` (v2.1.257 or later) affects more than obvious file reads. While it is on, a command the shell parser can't trace triggers a permission prompt, for example one that changes directory more than once or runs a subshell. This happens even when the command names only paths inside your working directories. The prompt doesn't apply when the command runs in the sandbox and the sandbox enforces the block.